You have just applied a configuration of Claude Platform resources, edited nothing, and planned again. If the plan wants to modify something, such as an agent that you left untouched, report that as a bug through the GitHub issues of `anthropics/terraform-provider-anthropic`. The expected output of that follow-up `terraform plan` under the beta Anthropic Terraform provider is `No changes`.